**Which headers does Archive Session accept?**

*Building a thin HTTP wrapper. Header list for archiving a session, please.*

The Archive Session endpoint of the Managed Agents beta in the Claude API, `POST /v1/sessions/{session_id}/archive`, lists three headers, and all three are marked optional:

- `anthropic-version`, a string
- `anthropic-beta`, an array of `AnthropicBeta` values
- `anthropic-workspace-id`, a string

Note the type difference: `anthropic-beta` is the one modeled as an array, while the version and workspace ID are single strings. Authentication is sent in addition to these. In the Claude API curl example it is an `Authorization: Bearer` header, and that example also sets the version and beta headers even though they are listed as optional.